Consider one product on Claude Platform that contains both a promptable and a non-promptable offering and provides Enterprise Frontier Safeguards (EFS) to end customers, the business's own customers. The non-promptable part may cover many end customers with one profile. Being in the same product doesn't let the promptable part use it: promptable traffic stays out of any shared user profile.